**I'd like more of our dev teams in Claude Security, but doesn't giving them access mean they can all create projects?**

No. Role-based access controls, new in the October 21, 2026 release of Claude Security, let admins decide who can view projects, who can triage findings, and who can create projects. Anthropic's stated purpose is that organizations can open Claude Security to more teams that own the code without giving everyone access to create projects. Admins enable Claude Security in the admin console and set who on their team can access it. This version was released in public beta for Claude Enterprise customers.